An anchor text whose Lexile sits outside the correct grade-band range of the CCSS (Common Core State Standards) should be flagged when an English Language Arts lesson is planned. The comparison is made whenever such a text is known, and it can come from either the teacher or the Learning Commons Knowledge Graph. Anthropic's `k12-lesson-plan-creation` skill, in the k12-teacher-skills repository, gives Claude this instruction under the name "Text complexity check."